A JWT issued at `1791230000` and expiring 300 seconds later, for a back end called `workload:prod:claude-integration-backend`, could authenticate an app in the Claude Platform OAuth beta with this payload:

```json
{"iss": "https://idp.example.com", "sub": "workload:prod:claude-integration-backend", "aud": "https://auth.claude.com", "iat": 1791230000, "exp": 1791230300}
```

None of these five claims can be left out. To fill in `aud` for your own app, open its **Client authentication** tab and copy the **Expected audience**. Such a JWT is called a client assertion.